**`heartbeat_precondition_failed`**

`heartbeat_precondition_failed` is an error code for environment work items in the Claude API's beta Environments reference, returned with HTTP status 412. It signals that the `expected_last_heartbeat` value does not match the heartbeat the server has stored, so another worker may hold the lease on the work item. The error's `details` field is a `BetaHeartbeatPreconditionFailedErrorDetails` object.

```
error_code: "heartbeat_precondition_failed"
details: BetaHeartbeatPreconditionFailedErrorDetails
```